StackBlitz reported two figures for Bolt, its vibe coding tool, in Anthropic's customer case study. It saw roughly 90% cache efficiency on the Claude Agent SDK, which reduces inference costs across high-traffic workflows and keeps them manageable across long-running ones. It also counted more than 10,000 users who had already uploaded their own design systems to Bolt.